**Clicking in the prompt and suggestion lists**

The prompt input in Claude Code's fullscreen rendering (a research preview of the CLI) responds to clicks: clicking anywhere in the text you're typing puts the cursor at that spot. The `/` command list and the `@` file list are clickable as well. Hovering highlights the row under the pointer, and a click on a suggestion accepts it.